**Q: I'm new to this plugin. What does the finished document from the employment-legal international-expansion skill look like?**

Step 6 of the international-expansion skill, in the employment-legal plugin of Anthropic's claude-for-legal repository, outputs a markdown plan. After the work-product header, it starts like this:

```markdown
## International Expansion: [Country] — [Date]

**First hire target:** [date]
**Headcount (12 months):** [N]
**Roles:** [list]
**Tracker:** ~/.claude/plugins/config/claude-for-legal/employment-legal/expansion-[slug].yaml
```

Three headed parts follow. The first is "EOR vs. Entity", where EOR means employer of record. The second is "Who needs to be looped in — and what to ask them". The third is an open items table, headed with the total count, that has columns for number, item, owner and status:

```markdown
| # | Item | Owner | Status |
|---|---|---|---|
| 1 | [item] | [owner] | Open |
```